Noor maintains an open-source Model Context Protocol (MCP) client in her spare time, and her backlog is long. A contributor opened an issue saying that the client ignores newer advice on long-lived logins. She needs to know whether anything breaks if it waits a few months.

According to MCP SEP-2207 (OIDC-Flavored Refresh Token Guidance, created 2026-02-04, Final), implementations that don't follow its guidance remain functional. They may behave suboptimally in two ways: missing refresh tokens, or unnecessary token issuance. Frequent re-authentication is the user experience problem that the SEP set out to address.

When Noor gets to it, and if her client can store refresh tokens securely, it SHOULD include `refresh_token` in `grant_types`. It MAY request `offline_access` when the Authorization Server's `scopes_supported` lists it. Neither step guarantees a token. The current MCP specification is the authority on present requirements.